Imagine a nightly job that calls the Claude API with a key that a teammate has since deleted. The job's requests are refused, and repeating them changes nothing, because this failure is not retryable. The outcome would be identical if the key had been revoked, or if it had been stored in an invalid format. In all three cases the response is HTTP 401 with the error type `authentication_error`.